Preparing a client pitch, a studio producer has four chores: see which AI models are on offer, price a job exactly, find past work and grab the client's colors and logo from their website. He asks which QuickDesign connector tools handle these.

The quickdesign skill's MCP tool table names four that fit, all with a cost of 0 and all labelled "(Phase 2)". `quickdesign_models` lists active AI models with their categories and cost shape. `quickdesign_calculate_cost` computes the exact credit cost for a model plus params. `quickdesign_design_list` lists the user's saved designs. `quickdesign_brand_scrape` runs a Brand DNA scrape of colors, fonts and logo. They belong to QuickDesign's MCP server at `https://app.quickdesign.io/api/mcp`, and the producer should note the Phase 2 label, which every tool in the table carries except `quickdesign_spy_search_brands`.